Published key fingerprints is the name of a table that Anthropic maintains outside the API for the Access Transparency transparency log, a beta feature read through the Compliance API. It holds the fingerprint of every key that signs checkpoints, the signed statements that commit to a log's entries. A verifier compares a key it already holds against the table. That key may have come from an earlier response of `GET /v1/compliance/transparency_log/keys`, or from tooling that pins it. The value of the comparison is that the path serving the log cannot alter the table.